**Someone pasted the wrong app's address**

During review of a port authority's cargo tracking agent, an engineer notices that the settings for its self-hosted Claude Managed Agents server request a Microsoft Entra ID token for an internal storage service. The value was copied from another project. The token is meant for the model gateway, which checks Entra ID tokens against its own app registration.

With `inference.credentials.supplier: azure`, `azure.scope` must be the application ID URI or the application ID of the gateway's registration, followed by `/.default`:

```yaml
inference:
  credentials:
    supplier: azure
    azure: { scope: "api://11111111-2222-3333-4444-555555555555/.default" }
```

Name only the gateway's own registration. The server hands this token to the gateway, so a token for another resource would let whoever runs the gateway act as the server there. In this case, the gateway's operator could have used the storage service as the server.